**Q: So Kai's idea is basically to layer AI over the security tools a company already has?**

No, its founding bet was the opposite. Kai, a cybersecurity startup that uses Claude, bet that defending against AI-enabled attacks required collapsing and replacing the fragmented stack of security tools rather than adding AI on top of it. Co-founder and CTO Damiano Bolzoni explained the reasoning: "When the foundation is fragmented, AI makes fragments faster. It does not close the gaps between them." Many security platforms carry architecture decisions made before the AI era, but Bolzoni said, "For us, there was no before. Kai was conceived and built at a moment when Claude and frontier models already existed."